**Q: If Claude Code sends a "plugin loaded" event, the plugin definitely loaded, right?**

Not in safe mode. Claude Code normally logs the OpenTelemetry event `claude_code.plugin_loaded` once per enabled plugin at session start. When a session is started with `--safe-mode`, though, the event is also sent for plugins that don't load:

```bash
claude --safe-mode
```

You can spot these sessions with the `safe_mode` attribute, which is `"true"` for a session started with that flag and `"false"` otherwise. The attribute requires Claude Code v2.1.169 or later. When building an inventory of plugins that really loaded, treat events with `safe_mode` equal to `"true"` separately, since they don't prove the plugin was active.